A freelance greeting-card designer already uses an AI assistant that is not Claude. She wants to enroll in a course from Anthropic about AI and creative practice, and she worries that she'll have to switch tools before she can follow along.

She can keep the one she has. For the Claude Academy course "AI Fluency for creative work", learners are recommended to have an AI tool available for hands-on practice. The examples in the lessons are shown in Claude.ai, yet any AI assistant will work. The designer can watch an example in Claude.ai and then try it in her usual assistant. A learner who has no tool at all should arrange access to one before starting, since it is the recommended way to get hands-on practice.